The metric `claude_code_self_hosted_runner_session_idle_seconds` helps diagnose queued sessions on a fixed fleet of Claude Code self-hosted runners (public beta on Team and Enterprise plans). Pick the idle time you'd allow, such as `1800` seconds for 30 minutes, and compare each session's series with it. Series above that value mean idle sessions are holding slots, and the fix is `--release-idle-session-min`. If every series is below it, no session has been idle that long, so add runners or set `--kill-session-after-min` for sessions that never go idle.